HTTP request headers can differ between Claude API requests without failing the preserved-thinking prefix check, which tests whether the conversation before a replayed thinking block is unchanged. One kind of header is an exception. A beta that makes the API inject a tool server-side, as code execution and the web-search fallback do, alters the tool set although the request body stays identical. A header diff matters for preserved thinking when it involves such a beta.